API tracing on Claude Platform is turned on by adding a destination, which can be done in the Claude Console or through the Admin API. The setup requires the Admin permission. This OpenTelemetry option covers any client, the OpenAI SDK included. It is supported on the Claude API, Claude Platform on AWS, and Claude Models on Google Cloud (Anthropic managed).